**Our dashboard shows 100% success on Messages API calls, but users say pages aren't being read. Where do web fetch failures show up?**

They are inside the response body. When the web fetch tool hits an error, the Claude API still returns HTTP 200, so status-based monitoring misses it. Claude receives the error result and continues the turn. The failure looks like this:

```json
{
  "type": "web_fetch_tool_result",
  "tool_use_id": "srvtoolu_a93jad",
  "content": {
    "type": "web_fetch_tool_result_error",
    "error_code": "url_not_accessible"
  }
}
```

To track failures, scan the response's content blocks for `web_fetch_tool_result`, check whether the nested `content` has the type `web_fetch_tool_result_error`, and log its `error_code`. A successful fetch has the type `web_fetch_result` in that position instead.